**Session creation returns a 400 after I added a site to my agent's web search allowlist. Cloud environment, `limited` networking, Claude Managed Agents. Why?**

The new site is probably outside the environment's `allowed_hosts`. With Claude Managed Agents (beta header `managed-agents-2026-04-01`), a cloud environment using `limited` networking applies that host list to `web_search` and `web_fetch`. Every entry in an enabled web tool's `allowed_domains` must fall within `allowed_hosts`, or creating the session fails with a 400 error. A session update that introduces such an entry is rejected the same way.

There are two fixes. Add the host to the environment's `allowed_hosts` if the agent needs the site, or delete the entry from the tool's `allowed_domains` if it doesn't.